**Which `case` label catches search result citations?**

*I followed the naming pattern of `CitationCharLocation` and `CitationPageLocation` for my search_result blocks, and I can't get the type name right.*

The pattern shifts for this type: the prefix is plural. The Claude API C# SDK names it `CitationsSearchResultLocation`, and it is the citation type for search_result blocks, which you send as `SearchResultBlockParam`. It offers `CitedText`, the quoted passage, and `Source`.

```csharp
foreach (var citation in text.Citations ?? [])
{
    switch (citation.Value)
    {
        case CitationsSearchResultLocation s:
            Console.WriteLine($"{s.CitedText} ({s.Source})");
            break;
    }
}
```

In this loop `text` is a `TextBlock` from the response. The matching accessor on the `TextCitation` union, `TryPickCitationsSearchResultLocation`, keeps the plural too.